Suppose an app moves its Messages API traffic from the Claude API to a cloud and wants the same models covered for classifier refusals (requests declined by safety checks). The Claude API covers Claude Haiku 5.5, Claude Sonnet 5.5 and 5.6, Claude Opus 5, 5.5 and 5.6, Claude Mythos 5, 5.1 and 5.2, and Claude Fable 5, 5.1 and 5.2. Exactly those twelve models are listed, as Available, on Microsoft Foundry (hosted on Anthropic) and on Claude Models on Google Cloud, in both its Google managed and Anthropic managed forms.